**Refusals and fallback on Claude Platform**

Refusals and fallback is the Claude Platform topic that covers two linked things: what a request looks like when the requested Claude model declines it, and how to get an answer from another model when that happens. The model that takes over is the fallback model. It can be reached through server-side fallback, client-side fallback, or a retry in your own code. Not every model has every route: Claude Haiku 5.5 has no server-side fallback and no fallback credit.